**Settings pushed while people were working**

At lunchtime, the IT lead of a veterinary clinic chain rolled out new Claude settings to the reception computers. The app was already open on several of them, and those receptionists still see a page asking them to sign in to claude.ai.

The clinics use Claude Desktop on third-party (3P). On a device with a profile or a local configuration, the standard claude.ai sign-in screen shows that the app did not read the configuration. One common cause is timing: the configuration was applied while the app was running.

The fix is to fully quit Claude Desktop and then relaunch it. If the sign-in screen remains afterward, the IT lead moves on to the other common causes, such as an `inferenceProvider` key that is missing or misspelled, or on Windows a user policy under `HKCU` that is ignored because machine policy exists under `HKLM`.